**Glossary: five terms for server-side tool turns in the Claude API**

*Server-side tool.* A tool that runs on Anthropic's infrastructure instead of in your code. Code execution and web search are examples.

*Server-side sampling loop.* The loop that the API runs within one request while Claude works with server-side tools. It has an iteration limit, so a long task may not finish in a single request.

*`pause_turn`.* The `stop_reason` on a response whose server-side loop reached that limit. The turn is unfinished, and the client continues it with another request. Before resending, the client adds the paused response to `messages` as a new assistant message, exactly as received:

```python
messages.append({"role": "assistant", "content": response.content})
```

Nothing in that content is trimmed, reworded or summarized. The server then picks up the work at the point where it stopped.

*Trailing `server_tool_use` block.* The block at the end of the appended paused response. The API detects it and resumes automatically. It is the whole signal, so the client must not follow the paused response with a user message such as "Continue."

*`container`.* A part of the response that appears when code execution was involved; its `container.id` identifies the sandbox in which the code ran. An agent does not have to declare the code execution tool to receive one. The web tools' dynamic filtering runs through code execution too, so a manual loop (one in which your code sends each request) that offers only web tools can still get a `container` back. Such a loop needs to record `container.id` and send it as `container` on later requests, just as a code execution agent does.